A travel-itinerary site built on the TypeScript Claude SDK shows "something went wrong" for every failure. The product owner wants separate notices for a slow response, an unreachable service and a billing problem.

Three classes, all properties of `Anthropic`, cover this. `APIConnectionTimeoutError` marks a client timeout, when the SDK stopped waiting. `APIConnectionError` covers every connection failure before a response arrives, timeouts included, so it is checked second. `APIError` is the wide net for these, for error responses and for error events in a stream, though not for a dropped stream.

Status 402 has no class of its own, so the code compares `status`:

```typescript
try {
  // Claude API call
} catch (err) {
  if (err instanceof Anthropic.APIConnectionTimeoutError) {
    // timed out
  } else if (err instanceof Anthropic.APIConnectionError) {
    // no response
  } else if (err instanceof Anthropic.APIError && err.status === 402) {
    // billing
  } else {
    throw err;
  }
}
```